**Why would Quantium bother training CEOs on AI tools? Surely executives only need to approve the budget and let their teams get on with it.**

Quantium's experience pointed the other way. Justin Spratt told Anthropic that AI Executive Edge, Quantium's C-suite GenAI training masterclass, came out of a pattern the firm kept seeing: the organizations moving fastest and getting the most economic value from AI had leaders using it for their own executive work, not just sponsoring it for others. He said a CEO, leadership team and board who don't use the tools can't credibly drive the agenda. According to Spratt, the sessions move the conversation from "should we invest in AI?" to "where do we deploy this next quarter?"